**Printing Claude API spans to the terminal in Ruby**

If you want to see each OpenTelemetry span (the record of a single traced operation) from the Anthropic Ruby SDK printed as console output, register a tracer provider whose span processor feeds a console exporter. Three names do the work: `OpenTelemetry::SDK.configure` opens the setup block, `SimpleSpanProcessor` is the processor added there, and `ConsoleSpanExporter` is the exporter handed to it. Run this ahead of the first Claude API call to be traced, then build the client.

```ruby
require "anthropic"
require "opentelemetry/sdk"

OpenTelemetry::SDK.configure do |config|
  config.add_span_processor(
    OpenTelemetry::SDK::Trace::Export::SimpleSpanProcessor.new(
      OpenTelemetry::SDK::Trace::Export::ConsoleSpanExporter.new
    )
  )
end

client = Anthropic::Client.new
```